**Inference profile ARNs for Claude on Bedrock**

An inference profile's full ARN can be passed in place of its ID when you call Claude on Amazon Bedrock's `bedrock-runtime` endpoint. It has this form:

```text
arn:aws:bedrock:{region}:{account-id}:inference-profile/{inference-profile-id}
```

The last placeholder holds the inference profile ID, which is a routing prefix, a period and the base model ID. For Claude Opus 5.6, one such value is `global.anthropic.claude-opus-5-6`. The other two placeholders take an AWS region and an account ID.